The headline table of a trial forecast report is exempt even from the last round of trimming. When keeping, merging, deleting and compressing have left a part above its word ceiling, Claude reduces the subsections that remain proportionally to their load, a measure tied to the ranking of the forecast's uncertainty. This final step is specified in `condense_part.md`, the condensing prompt of the Clinical Trial Forecast skill in Anthropic's GitHub repository anthropics/life-sciences.